**Q: Which Claude models still let a request finish on an assistant turn that I wrote myself? I'm trying to work out whether it's tied to the model or to the Messages API version.**

It's tied to the model. Ending `messages` with your own `assistant` text is called a prefill, and only Claude 4.5 and earlier models accept one, provided they aren't retired on the platform you use. Every other model, including `claude-opus-5-6`, rejects the request with a 400 error. The API version has no bearing on this, so moving to an older or newer one leaves the result the same. For a model that rejects prefills, make the last entry a `user` message and shape the reply with structured outputs or a system prompt instruction.